The cold-start interview of the ai-governance-legal plugin (Anthropic's claude-for-legal repository) records one of three statuses for each AI use case: approved, conditional or never. A conditional status prompts the question of what it takes, with options including privacy review, impact assessment, legal sign-off, specific vendor only, a human-in-the-loop requirement, or disclosure to affected parties. A never status prompts the question of why it is a hard no, whether because of a specific regulation, company policy or a past incident.